The runbook for a community radio station's playlist-notes tool tells volunteers to run a status command and look for a line containing `--api-key / ANTHROPIC_API_KEY`. A volunteer who just installed the newest major version of Anthropic's `ant` CLI cannot find that text and assumes the setup failed.

The label is what changed. `ant` v2.0.0 no longer has the `--api-key` and `--auth-token` flags, and its output names each credential by environment variable alone:

| Earlier releases | v2.0.0 |
| --- | --- |
| `--api-key / ANTHROPIC_API_KEY` | `ANTHROPIC_API_KEY` |
| `--auth-token / ANTHROPIC_AUTH_TOKEN` | `ANTHROPIC_AUTH_TOKEN` |

The shorter labels appear in three places: `ant auth status`, the first-run prompt of `ant apply`, and the note about multiple authentication sources. The runbook, and any script that matches the old strings, should look for the shorter names.